Hana's team keeps two copies of the same agent: one writes readable briefings for managers, and the other produces data for a dashboard. Every change has to be made twice, and the copies have drifted apart.

One agent built on the Claude Agent SDK can serve both audiences. According to Anthropic's agent-sdk-workshop, many production agents support both prose and JSON, using structured outputs, the SDK feature that returns JSON validated against a developer-defined schema. The workshop names two ways to do it. The first is a `--format json` flag on the agent, which selects JSON output. The second is a separate "export" sub-agent, a helper agent that converts the prose briefing into the structured shape. Hana can pick either approach and retire the duplicate copy.